Returning a Claude workspace to its organization's rate limit for one limiter type means clearing the override, which the Admin API's Rate Limits API does when the update request's `limits` entry has a `value` of `null`. Doing so where no override exists changes nothing. Zero doesn't clear anything: like every integer that is zero or greater, it is stored as the workspace's override. An entry that restores inheritance for input tokens per minute looks like this:

```json
{ "type": "input_tokens_per_minute", "value": null }
```